Every individual timesheet at a roofing company looks plausible this period, yet the owner suspects the total is off and that some labor landed on a job that has already closed.

Three cross-checks in the payroll-prep skill, from Anthropic's Small Business plugin, look beyond single employees. The first fires when gross pay for the whole run moved more than 10% from the prior period, and Claude names the driver, meaning what caused the move. The second fires when labor hours do not reconcile to job hours, and it applies when the business tracks labor to jobs. The third fires when a job has labor charged to it but no active work order.

The roofer would get a flag on the total if it crossed the 10% line, and another on any job missing an active work order. Claude asks about them and corrects neither.